Where does the model actually run when an agent works? In the Claude Managed Agents beta you can pin that location, which is how data residency is handled. The pin is part of the agent's configuration, a per-session override exists for runs that need a different value, and roster uniformity has to be taken into account. The field to set on the agent is `model.inference_geo`.